**Retiring the shared document of copied instructions**

A support team lead, Hannah, keeps a long document of carefully worded instructions for summarizing customer complaints. Agents copy from it into their AI tool, and half of them use last month's wording.

What she has built by hand corresponds to Prompts in the Model Context Protocol (MCP). In the MCP specification version 2026-07-28, Prompts are pre-defined templates or instructions that guide language model interactions. They are one of the three primitives, or building blocks, that an MCP server provides, alongside Resources and Tools.

Prompts fit because Hannah's text steers the model. It is not background data, which Resources cover, and it is not an executable function, which Tools cover. She asks her developer to define the complaint-summary wording as a Prompt on the team's MCP server, where agents invoke it by their own choice.